Kofi's ticket-search tool sometimes produces replies that are too long, and his quick fix chops the string at the maximum length. Now the JSON replies end mid-record, and the pointer to the next page skips tickets that were never fully shown.

The mcp-builder skill's SDK v2 guide in anthropics/skills rules this fix out. To stay under an MCP tool's `CHARACTER_LIMIT`, the cap on response length, a tool should return fewer items and never cut text. The guide gives two reasons. First, `next_offset`, the position where the next page starts, then points at the first item left out. Second, the JSON text still matches `structuredContent`, the structured copy of the same data.

Kofi replaces the string slice with code that drops tickets from the list and renders the page again, so both the text and the page fields reflect the shorter list.